**Auditing scrubbed agent memory versions**

When the stored content of an earlier version of an agent memory document is scrubbed, and the version itself stays in the document's history, that operation is called redaction. It affects only the chosen historical version. An auditor who wants to find such operations queries the Claude Compliance API's activity feed, `GET /v1/compliance/activities`, where each one is logged under the activity type `platform_memory_version_redacted`.